A name like `2025-01-15_QuarterlyReport_v2_FINAL.pptx` shows a file's date, document type, version and status in that order. So does `2025-01-15_Proposal_v3_APPROVED.pdf`, and a third example carries the status DRAFT. All three follow the pattern `YYYY-MM-DD_DocumentType_Version_Status.ext`, the standard format for the made-up Acme Corporation. It is defined under File Naming Conventions in REFERENCE.md, which belongs to the applying-brand-guidelines custom skill in Anthropic's claude-cookbooks GitHub repository.